**Q: I work at a health plan, and a colleague mentioned an Anthropic tool that looks for billing fraud. What is it, and does it tell you who committed fraud?**

It is the fraud-detection skill in Anthropic's Claude for Healthcare plugin, published in the GitHub repository anthropics/healthcare. The skill is aimed at payers and handles fraud, waste and abuse (FWA) detection: it takes a dump of claims and turns it into investigator-ready referral packets.

It does not decide that anyone committed fraud. Its outputs describe "indicators consistent with [scheme]" and are rendered only for review by the SIU, a payer's special investigations unit. The plugin as a whole is marked experimental and should not drive coverage decisions without qualified human review.